How long a designed binder lasts in the body is to be described from its intended format, never presented as something derived from its sequence. Claude therefore first names the planned use, whether imaging tracer, multimer, albumin-binder fusion, Fc fusion or bare binder, and then reports the half-life class that goes with it. This short pharmacokinetic statement is the PK note required by the Binder Gauntlet skill in the GitHub repository anthropics/life-sciences.